**Agent messages missing after I reconnect**

*Odd one! My Rust app shows a Claude Managed Agents session's output live. When the Wi-Fi blips, I call `events.stream(&session.id)` again and things resume, but a chunk of the agent's text never appears. Where did it go?*

Those events happened while you had no stream open. A stream from `events.stream(&session.id)` delivers only later events, meaning the ones that come after you open it, so reopening leaves a gap.

The missed events are in the session's history. After reopening the stream, read the history with `events.list(&session.id).auto_pager()`, where `events` is `client.beta().sessions().events()` from the beta Managed Agents methods. The history also holds events that your app already displayed, so skip the event IDs that you have handled.